Keeping the region and workspace ID out of Python source code is possible when calling Claude Platform on AWS, Anthropic's service reached through AWS infrastructure. Both required values can live in `AWS_REGION` and `ANTHROPIC_AWS_WORKSPACE_ID`, and the client picks them up at construction. The class that does so is `AnthropicAWS`, obtained by installing the SDK with its `aws` extra.

```bash
pip install -U "anthropic[aws]"
```

```python
from anthropic import AnthropicAWS

client = AnthropicAWS()  # region and workspace ID come from the environment
client.messages.create(model="claude-opus-5-6", max_tokens=1024, messages=[{"role": "user", "content": "Hello"}])
```